Crime-scene descriptions for a true-crime podcast's show notes come out of a small script that calls `claude-opus-5-5`. Now and then the request is refused, so the producer's developer wrapped the call in his own loop: spot the refusal, swap the model name, send everything again, and stitch the result together.

Claude Platform can do that retry on the server. With server-side fallback, the Claude API retries a refused request on another model and hands back a single response, so the script makes one call instead of managing two. The feature is in beta. To turn it on, send the beta header `server-side-fallback-2026-07-01` and include the `fallbacks` field in the request. It is offered in beta in two places: the Claude API, and Claude Models on Google Cloud (Anthropic managed).